Nine columns make up the ranked lead table in the Apollo plugin for Claude Code and Cowork: #, Name, Title, Company, Employees, Revenue, Email, Phone and ICP Fit, the last measuring the match to the ideal customer profile. Beneath it comes a summary of the form "Found X leads across Y companies. Z credits consumed." Presenting both is the sixth step of the `/apollo:prospect` skill.